**What the Lucid connector's listing claims**

The Lucid connector's listing in the Claude marketplace makes two claims about its benefit. According to the listing, users can "eliminate the bottleneck of context-switching," and they can provide the AI "with the visual context it needs" to accelerate their work. It gives two example situations in which this applies: jumpstarting a new process map and extracting insights from complex boards.